**I've written plenty of PowerShell, but I can't reproduce the failure of our Claude Desktop status line `.ps1`. How do I launch it the way the app does on Windows?**

Open a new PowerShell window and paste these lines, which start the script with the options and module path that Claude Desktop on third-party (3P) uses, along with its working directory and `PATH`:

```powershell
Set-Location "$env:SystemRoot\System32"
$env:PATH = "$env:SystemRoot\System32;$env:SystemRoot;$env:SystemRoot\System32\WindowsPowerShell\v1.0"
$env:PSModulePath = "$env:SystemRoot\System32\WindowsPowerShell\v1.0\Modules;$env:SystemRoot\System32\WindowsPowerShell\v1.0\Modules"
'{"session_id":"test","cost":{"total_cost_usd":1.24}}' | powershell.exe -NoProfile -NonInteractive -ExecutionPolicy Bypass -File "C:\Program Files\Example\status-line.ps1"
"exit code: $LASTEXITCODE"
```

Swap in your own script's path. The script's error messages, which `main.log` doesn't record, appear in the window, followed by its exit code. Any code other than 0 hides the status line. Claude Desktop runs `.ps1` scripts in Windows PowerShell, not PowerShell 7.